Suppose an application needs to track a phased background job of many agents that a Claude Managed Agents agent has started through dynamic workflows. Sessions send events of several kinds, such as `agent.tool_use` and `agent.mcp_tool_use`, so the client has to pick out the relevant ones. It does this by looking at how each event type begins. Types that start with `workflow_run.` are the ones to follow, and they form the `workflow_run.*` family.